**How am I supposed to word requests for Otto Travel in Claude? Is there a command syntax to learn?**

The examples in the Otto Travel plugin's Claude marketplace listing are ordinary sentences, and each one mentions Otto by name. For a flight with a seat preference and a price cap, it suggests "Ask Otto to book me SFO to JFK Tuesday morning, aisle seat, under $600". To add a night to a hotel stay, the example is "Otto, extend my Chicago hotel one more night". Moving a flight to another day reads "Have Otto move my Thursday flight to Friday", and a car request reads "Otto, get me a midsize rental car at O'Hare Tuesday through Thursday".